The operations lead for a comic-book lettering tool sees `transcripts_storage_required` after pointing a workspace at the studio's Amazon S3 bucket and wonders which setting is missing.

Under Enterprise Frontier Safeguards (EFS, in beta), the Admin API field `inference_data_privacy.transcripts_storage` sends Transcripts and Safety Cases to customer-owned storage, provided the bucket can receive them. The Claude Console calls it **Safety Case and Transcript storage**. The error means it must be set in the same attach or Create Workspace request, with type `external` and the same ID as `safeguards_storage`. In Python:

```python
import anthropic

client = anthropic.Anthropic()

bucket = {
    "type": "external",
    "external_storage_id": "estrg_01SDCCSbTxrXDpWc1phhtcfK",
}

workspace = client.beta.organization.workspaces.update(
    "wrkspc_01JwQvzr7rXLA5AGx3HKfFUJ",
    inference_data_privacy={
        "safeguards_storage": bucket,
        "transcripts_storage": bucket,
        "human_review": {"type": "disabled"},
    },
    betas=["efs-2026-10-01"],
)
```

Confirm first that the key or token belongs to the right organization, since the first successful attach ties the bucket to it and that tie should be treated as permanent.